Claude Code inherits environment variables from the terminal that launches it, so the exports have to happen first. Agreement to the EULA at https://www.minecraft.net/eula is signalled with `export MINECRAFT_EULA=accept`, and a unique name goes in `PARTICIPANT`. The key in `ANTHROPIC_API_KEY` can be skipped where OAuth or workload-identity SDK auth is already present in the environment. These three variables make up the environment step of Agent Battle, Anthropic's workshop in which Claude plays Minecraft.